Aiko, a mobile developer, keeps writing follow-ups such as "tell the one doing the login screen to wait." She would rather refer to her Claude Code helpers by fixed labels that she chose herself.

Claude Code agent teams support that. In this experimental feature, turned on with `CLAUDE_CODE_EXPERIMENTAL_AGENT_TEAMS=1`, a lead session spawns teammate sessions and gives each one a name at that moment. The name works as an address, since any teammate can use it to message any other teammate.

To make the names predictable, Aiko states them in her spawn instruction to the lead:

```text
Spawn three teammates. Call them login-ui, auth-api, and qa.
login-ui builds the screen, auth-api handles the endpoint, and qa writes tests.
```

Later prompts can then use those names directly, for example "Ask qa to message auth-api about the failing token test."